**Q: Our app never shows Claude's reasoning to users, so I figured I'd set the thinking `display` to `"omitted"` and trim our API bill. How much will that save?**

It saves nothing. On the Claude API, thinking is the work Claude does before it answers, and `display` only changes how much of that work you see. The charge covers the full thinking whatever `display` value you pick, and `"omitted"` is no exception. Hiding the text can still be worthwhile for another reason: in a streamed response, the answer can begin sooner because no thinking text is sent ahead of it. The setting that governs how many tokens Claude spends on a whole response, thinking included, is effort.